Anthropic support, reachable through https://support.claude.com/en/articles/9015913-how-to-get-support, is the contact point when the Claude Console has no way to submit your OAuth app for review. One condition that causes this is the region of the organization's default workspace. With an EU default workspace, both first submissions and subsequent changes to a Sign in with Claude app (beta) are affected, so check where yours is before you plan a launch date.